**Q: I've built plenty of API clients, and my habit is to retry on 5xx and give up on 404. Same rule for an MCP tool that books rooms?**

For a tool that changes data, such as `book_room`, it runs the other way. A status code of 500 or higher means the API failed, possibly after saving the booking, so Claude shouldn't retry. A 404 here means the room doesn't exist. Nothing was booked, so Claude can safely try again with the right ID, and the error can name the lookup tool that finds it. In the MCP Python SDK:

```python
if response is None or response.status_code >= 500:
    raise ToolError(
        "The booking may or may not have gone through. "
        "Do not retry or book another room. Ask the person to check."
    )
if response.status_code == 404:
    raise ToolError(
        f"No room has the ID {room_id}. "
        "Call find_available_rooms to look up the room's ID."
    )
```

`response` is `None` when the API didn't reply at all.